The `review-pr` command in the GitHub repository anthropics/claude-code-action has Claude review a pull request with five named subagents, which the command lists as covering key areas of the review:

```
- code-quality-reviewer
- performance-reviewer
- test-coverage-reviewer
- documentation-accuracy-reviewer
- security-code-reviewer
```

This list appears in `.claude/commands/review-pr.md`, directly after the instruction to perform a comprehensive code review using subagents.